**Telling Claude Platform on AWS which workspace a deployment update targets**

The AWS address for updating a Managed Agents deployment, `https://aws-external-anthropic.$AWS_REGION.api.aws/v1/deployments/$DEPLOYMENT_ID`, contains a region and a deployment ID but no workspace. The Claude Platform on AWS example for the beta Update Deployment endpoint names the workspace in a header instead. It reads the ID from `$ANTHROPIC_AWS_WORKSPACE_ID` and adds this line to the curl command:

```bash
-H "anthropic-workspace-id: $ANTHROPIC_AWS_WORKSPACE_ID"
```

So on this platform the workspace is given by the header `anthropic-workspace-id`.